A cheese cooperative's ordering backend refuses one forecasting agent and everyone who logs in through the vendor portal. After the next platform upgrade, both blocks could vanish while the logs look normal.

The agents run on self-hosted Claude Managed Agents. When you upgrade from 0.17.0 or earlier, two changes can make deny rules in your own services silently stop applying. First, an identity provider's `issuer_url` has to move from HTTP to HTTPS, so a rule that matches only the old URL no longer matches. Second, the `sub` claim of agent tokens gets a different format, which breaks rules written for the old one.

The cooperative adds the HTTPS URL to every rule that matches the issuer's URL. It rewrites the agent rule to match on `agent_id` instead of `sub`. If the backend trusts several issuers, the rule matches on `iss` too.